**What's BLUF, and why does the executive-briefing skill use it?**

BLUF stands for Bottom Line Up Front, and it is the principle on which the executive-briefing skill in Anthropic's claude-agent-sdk-demos repository builds its briefings. The skill, which turns research findings into briefings for executives, puts it this way: "Start with the conclusion. Executives are busy - lead with what matters." In practice the conclusion opens the briefing instead of arriving after the supporting material. The reason the skill gives is the reader's limited time.